**Q: New to this. My connector exposes about 25 tools, but the Claude developer portal lists fewer. Where did the rest go, and what am I looking at?**

The Usage by tool table at claude.ai/directory/manage is limited to your published remote MCP server's top 15 tools, ranked by call volume. Rows for tools with fewer than 5 calls are omitted too, so you may see fewer than 15.

Each row gives three figures: calls over the last 7 days, the overall error rate, and the tool-result error rate. A tool-result error is one that the tool returns in its own MCP result with `isError: true`, as opposed to a request-level failure such as a 5xx response or timeout. Metrics are in beta and update daily, with up to 24 hours of lag.